**"Cowork requires QEMU" in Claude Desktop on Linux (beta)**

"Cowork requires QEMU" is the message that the Claude desktop app on Linux (beta) shows when the QEMU and UEFI firmware packages are missing. Cowork, the app's feature for longer agentic work, needs them for the virtual machine that runs its tasks. Install the packages that the message lists, then restart the app:

- x86_64: `qemu-system-x86`, `ovmf` and `virtiofsd`
- arm64: `qemu-system-arm`, `qemu-efi-aarch64` and `virtiofsd`

Ubuntu 22.04 is an exception for one package. It has no `virtiofsd` package, so the app uses a bundled copy on that release.